**Q: Is writing to the prompt cache charged like normal input on the Claude API?**

No, cache writes cost more than regular input, and the amount depends on the cache duration. A write for the 5-minute duration is billed at 1.25x the input rate, and a write for the 1-hour duration at 2x. Cache reads go the other way: they cost a fraction of base input, and that fraction differs by model, so no single read figure holds across Claude models. When computing costs, price writes and reads as separate token counts, and take the current values for your model from the pricing page instead of relying on memory.